# Briefing for sales teams: Common Room call-prep and the skills it works with

**The plugin.** The Common Room plugin is partner-built and lives in Anthropic's knowledge-work-plugins GitHub repository. It links Claude to Common Room's MCP server and supplies ten skills for go-to-market workflows, including account research, contact research, outreach, prospecting, weekly briefings, and call prep with follow-up.

**Starting call-prep.** The skill handles both ends of a customer or prospect call. Before the meeting, a seller can say "prep me for my call with [company]" or "what should I know before talking to [company]" to get preparation built on Common Room signals. After it, "log my call with [company]" or "update Common Room after my meeting" starts the logging of outcomes.

**Attendee research.** For every external attendee, call-prep hands off to the contact-research skill. The focus is on four things: the person's role and influence in the buying process, their own activity, recent signals of what they currently prioritize, and their Spark persona. Spark is one of the research sources in Common Room's data, and the persona is included only if one is available.

**Control over writes.** The skill writes nothing to Common Room after a call unless the seller approves it. Proposed updates are grouped by record, and the seller gives one approval per group. Claude's instructions are then to report what was written and anything that was rejected, with the reason.

**Next actions.** Once the approved updates are written, call-prep offers two options: a follow-up email through the compose-outreach skill, or adding the attendees to a segment.